A release engineer, Ben, wants one deployment request to hand his client the build and test steps to run, then report the final outcome. The Model Context Protocol (MCP) tasks proposal SEP-1686, created 2025-10-20, illustrated such a flow as nested tasks, which were future work and not part of its accepted design.

In the example, the client polls the parent with `tasks/get` and discovers a `childTasks` list. It starts each subtask with `tools/call`, passing both IDs in `_meta`:

```
tools/call "run_build"
_meta: {taskId: "build-456", parentTaskId: "deploy-123"}
```

The client does the same for `run_tests` with `test-789`, then polls each child with `tasks/get`. Once `deploy-123` reports `completed`, the client fetches the output with `tasks/result`. Ben can study the flow as a design idea, but SEP-1686 is a historical record, and he should build against the current MCP specification.